**Three of us are splitting up a custom verifier for the Access Transparency log: one on parsing, one on leaves, one on proofs. What should each person have open?**

The work maps onto the standards behind Anthropic's Access Transparency transparency log like this:

- **Parsing tiles, entry bundles, and checkpoints:** C2SP tlog-tiles (https://c2sp.org/tlog-tiles) and C2SP signed note (https://c2sp.org/signed-note) define these wire formats.
- **Rebuilding leaves:** RFC 8785 (https://www.rfc-editor.org/rfc/rfc8785) defines the JSON Canonicalization Scheme used for the log's entries.
- **Checking proofs:** RFC 9162 (https://www.rfc-editor.org/rfc/rfc9162) defines the Merkle tree, inclusion proofs, and consistency proofs.

Anthropic's open-source verifier, `axt-verify`, is at https://github.com/anthropics/axt-verify if you want to read an existing implementation. The log is read through the Compliance API and is in beta, so its endpoints and response shapes can change while you build.